The prompt attacks filter in an Amazon Bedrock guardrail needs prompts wrapped in input tags. As of Claude Code 2.1.316, the Claude apps gateway can add those tags on its Bedrock upstreams, and it can extend the tagging to the system prompt when the value `all_messages_and_system` is used. The upstream setting for this is `guardrail.input_tagging`.